**Is it `anthropic.NewBetaToolFromJSONSchema`?**

*I remember the function name, and I assumed it hangs off the `anthropic` package like the client does. Claude Go SDK. What's the correct call?*

The prefix is `toolrunner`, and it needs its own import. The client comes from `github.com/anthropics/anthropic-sdk-go/v2`, while the helper that builds tools for the beta tool runner comes from `github.com/anthropics/anthropic-sdk-go/v2/toolrunner`. Pass it a name, a description and a handler, which is the function that runs when Claude calls the tool. It returns the tool and an error, so check that error immediately.

```go
import (
	"log"

	"github.com/anthropics/anthropic-sdk-go/v2"
	"github.com/anthropics/anthropic-sdk-go/v2/toolrunner"
)
```

```go
client := anthropic.NewClient()

getWeather, err := toolrunner.NewBetaToolFromJSONSchema(
	"get_weather",
	"Get the current weather in a given location.",
	handler,
)
if err != nil {
	log.Fatal(err)
}
```